After discovering `client.Messages.CreateStreaming`, the developer of a meeting-agenda drafting tool writes `var result = await` in front of it, the way she does for her other Claude calls, and is unsure how to get at the pieces of the reply.

Streaming methods in the Anthropic C# SDK return `IAsyncEnumerable`, the .NET type for a sequence that is iterated asynchronously. The way to consume it is `await foreach`:

```csharp
using System;
using Anthropic;
using Anthropic.Models.Messages;

AnthropicClient client = new();

MessageCreateParams parameters = new()
{
    MaxTokens = 1024,
    Messages = [new UserMessageParam { Content = "Draft an agenda for a budget meeting" }],
    Model = Model.ClaudeOpus5_6,
};

await foreach (var message in client.Messages.CreateStreaming(parameters))
{
    Console.WriteLine(message);
}
```

The loop body runs once for each chunk of the response as it arrives. Her request-building code needs no change, because `CreateStreaming` takes the same kind of `MessageCreateParams` object that `client.Messages.Create` takes.